Long context support for Claude Sonnet 4, meaning its context window of up to 1 million tokens, was in public beta on the Claude Developer Platform when Anthropic announced it on August 12, 2025. Access on that platform was for customers with Tier 4 and custom rate limits. Anthropic said that broader availability would roll out over the weeks that followed.